**message + define_outcome = 400. Why?**

*Managed Agents, async tools enabled, status `requires_action`. One request carrying `user.message` and `user.define_outcome`. Rejected. What order does it want?*

Calls first, outcome second. Claude Managed Agents (beta, header `managed-agents-2026-04-01`) returns a 400 for that exact combination: a session with async tools is at `requires_action`, and the request with your `user.message` event also includes a `user.define_outcome` event. The fix is to answer the calls before you define an outcome.

A similar rule covers `user.interrupt`: combined with a `user.message` event at `requires_action`, it also gets a 400. The remedy differs, though. An interrupt goes in its own request, while an outcome waits until you've answered the calls.